One narrow case escapes the zero data retention (ZDR) exclusion for Claude Managed Agents: running Managed Agents self-hosted under Legacy ZDR. Outside that case, the beta product is not ZDR eligible. No comparable case exists for HIPAA, because that exclusion reaches every sub-feature of Managed Agents. A developer who configures permission policies for agent, MCP or custom tools is therefore working with a feature whose data handling status is "Not eligible" for HIPAA and, apart from the Legacy ZDR case, for ZDR.